**Code review question: a teammate's Claude Managed Agents toolset says `"enabled": true` in one place and `"enabled": false` a few lines later. Is that a contradiction?**

Probably not, because `enabled` is valid at two levels of the `agent_toolset_20260401` entry, the item in an agent's `tools` array that provides the built-in tools. Inside `default_config` it is the default for the toolset as a whole. Inside an item of `configs` it concerns only the tool that the item's `name` identifies.

```json
{
  "type": "agent_toolset_20260401",
  "default_config": { "enabled": true, "permission_policy": { "type": "auto" } },
  "configs": [
    { "name": "bash", "enabled": false }
  ]
}
```

Read this as "tools on by default, `bash` off." During review, check which object each `enabled` sits in. The structure is part of `POST /v1/agents` in the `managed-agents-2026-04-01` beta.